Thinking parameters and `output_config.effort` differ in how surely they invalidate Claude's prompt cache. The thinking configuration, meaning the mode plus `budget_tokens` in extended mode, is rendered into the prompt, so changing it always invalidates cached message blocks. Tool and system caches are also invalidated on models that render the configuration ahead of them. Changing the effort value can invalidate message blocks, and on some models the tool and system caches too. For both settings, the outcome for tools and system is model-specific.